**I need the status codes and headers for my Streamable HTTP server's traffic. Does the MCP Inspector go that low, or only to JSON-RPC?**

It goes that low. The Network tab of the MCP Inspector web client shows the HTTP layer for SSE and Streamable HTTP servers: status codes, request headers, response headers, and bodies. On modern connections it also highlights the standardized `Mcp-*` headers and decodes sentinel values.

Requests are sorted into categories. Alongside `auth` and `transport` there is a `discovery` category, which is where Server Card and AI Catalog requests are listed. For the JSON-RPC view of the same traffic, use the Protocol tab; for a stdio server's diagnostics, use the Console tab.